In Anthropic's product-management plugin, the competitive-brief skill names six common patterns behind won and lost deals. A feature gap means a competitor has a specific capability you lack and the buyer treats it as a dealbreaker. Integration advantage means a competitor integrates with tools the buyer already uses. Pricing structure concerns which pricing model fits the buyer. Incumbent advantage means the buyer stays put because switching cost is too high. Sales execution covers a better demo, faster response and more relevant case studies. Brand/trust means the buyer chooses the safer or better-known option.